**Tool reference: the 12 tools of the Intuit Developer plugin**

The Intuit Developer plugin in the Claude marketplace, which helps developers set up an Intuit API integration, lists 12 tools. Sorted by the words in their names, they fall into four groups.

| Group by name | Count | Tool names |
|---|---|---|
| App | 3 | `Intuit_developer_app_create`, `Intuit_developer_app_read`, `Intuit_developer_app_update` |
| Sandbox | 4 | `Intuit_developer_sandbox_create`, `Intuit_developer_sandbox_delete`, `Intuit_developer_sandbox_list`, `Intuit_developer_sandbox_reset` |
| Connectivity, OAuth and workspace | 3 | `Intuit_developer_connectivity_status`, `Intuit_developer_oauth_details`, `Intuit_developer_workspace_read` |
| QuickBooks API | 2 | `Intuit_quickbooks_api_describe`, `Intuit_quickbooks_api_search` |

The sandbox group is the largest. A sandbox is a test environment, and the four tool names end in create, delete, list and reset. The app group has three tools, whose names end in create, read and update. Comparing the two shows that only `create` appears in both groups, and that the single tool with `delete` in its name belongs to the sandbox group.

Each of the three tools in the third group stands alone. One is named for connectivity status, one for OAuth details (OAuth being a standard for authorizing an app's access to a service) and one for reading a workspace.

Two prefixes cover the whole set. Ten names start with `Intuit_developer_`, while the search and describe tools start with `Intuit_quickbooks_api_`. Every name begins with a capital "I" and separates its words with underscores.